Exit code 2 is how a Claude Code `PreToolUse` hook script blocks a tool call. The message the script writes to stderr is returned to Claude, so it can explain the refusal. Exit code 0 leaves the call unblocked. The `db-reader` subagent's validation script blocks a SQL write with these two lines:

```bash
echo "Blocked: Write operations not allowed. Use SELECT queries only." >&2
exit 2
```

Commands that pass its checks reach `exit 0` instead.